`web_search`, like its companion `web_fetch`, has an `enabled` setting in the agent toolset of Claude Managed Agents (beta). Setting it to true is appropriate in just one situation: the job, as it was described, needs the web. An agent meant for general-purpose or open-ended work does not meet that test, so both tools stay disabled for it. When you build such an agent for someone else, tell them how to switch the web tools on. In the Java SDK the off state looks like this:

```java
.addConfig(BetaManagedAgentsWebFetchToolConfigParams.builder().enabled(false).build())
.addConfig(BetaManagedAgentsWebSearchToolConfigParams.builder().enabled(false).build())
```